Aiko leads a platform team that builds a reusable admin toolkit for several customer organizations on the Claude API. She wants to add a screen showing company-wide webhooks and needs to write down who will be able to use it.

The screen would rest on organization webhook endpoints, which are webhook endpoints that belong to the organization rather than to one of its workspaces. Two availability facts belong in her notes. The feature is in beta, and it is not available to organizations with HIPAA readiness enabled, so the screen cannot serve any organization that has that setting on.

For the others, access is still conditional. Anthropic turns the feature on for each organization, and every request, such as `GET /v1/organizations/webhooks/{webhook_endpoint_id}`, must send `anthropic-beta: webhooks-2026-10-07`. A request returns `404` if the header is missing or the organization is not yet enabled.